"If my advisor's firm uses AI, who answers for the advice I get?" A retired business owner asks this while comparing wealth firms to look after her family's finances.

One firm's answer appears on Anthropic's Claude for Financial Advisors page. Mercer Advisors, which says it builds family offices aligned with client interests, describes the division of work this way: "Claude helps our teams to work seamlessly across clients' financial lives, while judgment and accountability stay with the advisor."

So at Mercer Advisors, by the firm's own account, Claude assists the teams and the human advisor remains the one who decides and who is accountable. Mercer ties the partnership to a parallel it sees between the two companies: Anthropic builds AI aligned with human values, and Mercer builds family offices aligned with client interests. Mercer adds that this is how AI should work in any profession built on trust.